**How to orient yourself in the Zoom Video SDK for iOS with the Zoom plugin**

The partner-built Zoom plugin for Claude, published in the anthropics/knowledge-work-plugins repository on GitHub, helps choose the right Zoom surface, shape implementations and debug failures. For Video SDK work on iOS it includes a file called the iOS Reference Map. These steps show how a developer can use the two together.

1. Install the `partner-built/zoom-plugin` directory as a local Claude plugin. Its manifest is at `.claude-plugin/plugin.json`.

2. If you have a Zoom app idea but have not settled on a product, run the `/start` workflow, which routes the idea to the right product and build path.

3. When the work involves the Video SDK on iOS, match your question to one of the four API areas that the iOS Reference Map says to focus on:
   - A question about a session belongs with session lifecycle and context models.
   - For participant or media state, look to the delegate callbacks.
   - Audio, video and share each fall under the helpers area.
   - The remaining area covers chat/command and advanced control surfaces.

4. Open one of the two documentation sources that the map uses as anchors. Go to https://developers.zoom.us/docs/video-sdk/ios/ for the integration docs. To browse by class, use the API class index at https://marketplacefront.zoom.us/sdk/custom/ios/annotated.html.

The two anchors sit on different hosts: the integration docs are on `developers.zoom.us`, while the class index is served from `marketplacefront.zoom.us`.